Claude Platform on AWS offers the browser and computer use SDK toolsets, the Python and TypeScript classes for running Claude against a browser or desktop, in beta on the Messages API. Supported models are Claude Fable 5.2, Fable 5.1, Fable 5, Opus 5.6, Opus 5.5, Opus 5, Opus 4.8, Sonnet 5.6, Sonnet 5.5, Sonnet 5, and Haiku 5.5. The Claude Mythos family has no entry on this platform's list for the toolsets.